**Debugging log: two surprises in a nightly C# job that calls the Claude API**

**Bug A: the job sees fewer message batches than exist.**

```csharp
var page = await client.Messages.Batches.List();
foreach (var item in page.Items)
{
    Console.WriteLine(item);
}
```

In the Anthropic C# SDK, `Items` holds a single page of results, and this loop never requests another. The short fix is `Paginate`, which yields an `IAsyncEnumerable` spanning all pages and fetches more automatically:

```csharp
await foreach (var item in page.Paginate())
{
    Console.WriteLine(item);
}
```

If the job has work to do at each page boundary, it can advance by hand:

```csharp
while (true)
{
    foreach (var item in page.Items)
    {
        Console.WriteLine(item);
    }
    if (!page.HasNext())
    {
        break;
    }
    page = await page.Next();
}
```

**Bug B: `AnthropicInvalidDataException` comes from code far from any request.**

The job stored a message returned by `client.Messages.Create` and read one of its properties later. The stack trace points at that read. This matches the SDK's default: on the rare occasion that a response does not match the expected type, nothing is thrown when it arrives, and the exception is raised only on direct access to the property.

To check the whole response upfront, pick one scope. In these lines, `parameters` is a `MessageCreateParams`.

```csharp
// One response
var message = await client.Messages.Create(parameters);
message.Validate();

// One call
var checkedMessage = await client
    .WithOptions(options => options with { ResponseValidation = true })
    .Messages.Create(parameters);

// A whole client
AnthropicClient validatingClient = new() { ResponseValidation = true };
```